**cosign 3, public `us-docker.pkg.dev` address, digest matches the releases list. Still `no signatures found` on the MCP tunnel chart. Now what?**

You've covered the three checks for that error, so contact your Anthropic account team, and leave the chart uninstalled in the meantime. The same rule covers Claude Enterprise MCP tunnel images: anything that fails cosign release verification shouldn't be installed or run.

The account team is also the next stop when cosign prints an error that is neither `no signatures found` nor `tuf refresh failed`. The `tuf refresh failed` case is one you handle yourself, by allowing access to `tuf-repo-cdn.sigstore.dev` or verifying from another machine.